A `schema_enforcement_failed` response is one to throw away entirely. Claude Opus 5.6 and Claude Sonnet 5.6 set this `stop_reason` when their structured output never matches the JSON schema, and nothing in such a response is fit for use. Its `content` may be empty, any JSON in it may be cut short, and tool calls it contains must not be executed.

```python
if response.stop_reason == "schema_enforcement_failed":
    response = None  # discard: do not parse it, do not run its tool calls
```